**Which knob controls the amount of reasoning in a Claude agent, and how would I verify that turning it did anything?**

Effort is the setting to adjust. On the Claude API, changing effort changes how much Claude thinks, whether you want more reasoning or less.

Verify with usage numbers. Run a question through the agent and sum `response.usage.output_tokens` and `response.usage.output_tokens_details.thinking_tokens` over every request in that turn. Change effort, ask again, and compare the two pairs of totals. Don't judge by the summarized thinking text, since summaries don't show what the thinking cost. Bear in mind that thinking is included in the output total, so the output count covers both the reasoning and the rest of the response.